One tool, named `ask_introhive`, makes up the entire tool list on a Claude marketplace page for a plugin aimed at professional services firms. The same page describes tasks such as identifying who knows a key prospect and generating meeting briefs, yet it names only that single tool. The listing belongs to Introhive, and the tool is part of the Introhive MCP Server.